Overriding an organization's permission deny rules is one of the risky things a user-installed mod, a TypeScript customization for Claude Code, is blocked from doing on Team and Enterprise plans and on machines with managed settings. The block comes from a built-in mod that loads ahead of the others, named `sec-default`, short for "security default." Viewing its code shows the restrictions it enforces. An admin who chooses to put their own mods first retains those protections by including `sec-default` in the list.